**First day with the `ant` CLI! Could someone show a complete, copy-pasteable command that creates an agent without a pile of flags?**

You can skip flags entirely and write the request body as YAML in a heredoc, a block of text that the shell passes to the command's standard input:

```bash
ant beta:agents create <<'YAML'
name: Research Agent
model: claude-opus-5-6
system: |
  You are a research assistant. Cite sources for every claim.
tools:
  - type: agent_toolset_20260401
YAML
```

The document sets the agent's name, its model, a multiline system prompt under `system: |`, and a `tools` list with one entry. The final `YAML` line closes the heredoc. Agents are in beta, so the command sits under `beta:`, and `ant` sends the appropriate `anthropic-beta` header automatically.